Sailors using a passage-planning assistant often send two notes in a row, and the app sometimes inserts a `role: "system"` message with fresh instructions. The developer is choosing where the summarized part of the chat should end.

With on-demand compaction on the Claude API (beta `compact-2026-09-04`, `"compaction": {"type": "summarize"}`), that boundary has a rule. The first message kept after compaction must not be one the API would merge into the last summarized message. Two cases merge: a message with the same role as the last summarized one, and a `role: "system"` message.

If the summarized `messages` end on a `user` note, the first kept message cannot be another `user` note or a system message, while the `assistant` reply to that note is fine. Compacting exactly the `messages` of a request already sent, and keeping the turns that directly follow, is the intended way to set the boundary.